Wei is happy with most of what Claude built in a Claude Code cloud session, but the feature isn't ready for teammates to review formally. He wants it on GitHub marked as work in progress.

The **Changes** card in the panel beside the chat handles both kinds of pull request. Clicking **Create PR** makes a pull request, and Claude Code generates its title and description.

A draft takes an extra step. Wei right-clicks **Create PR** and selects **Create draft PR**. That selection changes what the button does, and he still has to click the button afterward to open the draft. If the card is out of view, he first shows the panel again with **Activity panel** or **Show session rail** in the session's title bar.